**Q: Our MCP Interest Group wants to prototype an extension. A colleague says that we need an accepted SEP before we can try anything, and that only Working Groups may experiment anyway. True?**

Your colleague is mistaken on both points. In the Model Context Protocol (MCP) project, SEP-2133 lets any Working Group (WG) or Interest Group (IG) experiment with an extension before a formal Specification Enhancement Proposal (SEP) exists. An Interest Group qualifies just as a Working Group does.

The experiment takes place in an `experimental-ext-` repository. Starting an experimental extension this way is one of the participation routes named in the MCP roadmap last updated 2026-11-16. Should your group later decide to write a formal SEP, read the SEP guidelines before opening it.